Two STS grants resolve one particular rejection from Claude Platform on AWS. Read the error text to learn which IAM principal it names, then allow that principal both `sts:TagGetWebIdentityToken` and `sts:GetWebIdentityToken`. Principals that use API keys need these actions just as principals that sign with SigV4 (Signature Version 4) do. The response that calls for this fix is a 403 `permission_error` citing either of the two actions.